# Which request form adds a telemetry destination workspace on your platform?

The Add a Telemetry Destination Workspace endpoint puts one workspace on the workspace list of a telemetry destination, the place that receives workspace spans. It has a curl form for each of three platforms. All three end in the same path, with two string parameters: `destination_id` (`tdst_...`) and `workspace_id`, the workspace to add (`wrkspc_...`). The endpoint also accepts an optional `anthropic-version` header. The host and the authentication differ.

**Choose the Claude API form** when you call `api.anthropic.com` with an API key. The POST is empty and the key is sent as a bearer token.

```bash
curl https://api.anthropic.com/v1/organizations/telemetry_destinations/$DESTINATION_ID/workspaces/$WORKSPACE_ID \
    -X POST \
    -H 'Content-Length: 0' \
    -H 'anthropic-version: 2026-10-21' \
    -H "Authorization: Bearer $ANTHROPIC_API_KEY"
```

**Choose the Claude Platform on AWS form** when you work with AWS credentials. The host contains the region, and the request is signed with SigV4.

```bash
curl https://aws-external-anthropic.$AWS_REGION.api.aws/v1/organizations/telemetry_destinations/$DESTINATION_ID/workspaces/$WORKSPACE_ID \
    -X POST \
    -H 'anthropic-version: 2026-10-21' \
    --aws-sigv4 "aws:amz:$AWS_REGION:aws-external-anthropic" \
    --user "$AWS_ACCESS_KEY_ID:$AWS_SECRET_ACCESS_KEY" \
    -H "x-amz-security-token: $AWS_SESSION_TOKEN" \
    -H "anthropic-workspace-id: $ANTHROPIC_AWS_WORKSPACE_ID"
```

**Choose the Google Cloud (Anthropic managed) form** when you reach Claude through a Google Cloud project. The URL includes the project, and the bearer token comes from gcloud.

```bash
curl https://claude.googleapis.com/v1/projects/$ANTHROPIC_GOOGLE_CLOUD_PROJECT/locations/global/claudeOrganization/invoke/v1/organizations/telemetry_destinations/$DESTINATION_ID/workspaces/$WORKSPACE_ID \
    -X POST \
    -H 'Content-Length: 0' \
    -H 'anthropic-version: 2026-10-21' \
    -H "Authorization: Bearer $(gcloud auth application-default print-access-token)"
```